**Q: My MCP client renders icons that servers supply. They're only images, so can I load whatever URI arrives?**

You should apply two checks first. In the Model Context Protocol (MCP) 2026-07-28 schema, the `src` field of the `Icon` type is a standard URI pointing to an icon resource. It may be an HTTP/HTTPS URL or a `data:` URI with Base64-encoded image data.

Two SHOULD-level requirements apply to consumers such as your client. Consumers SHOULD take steps to ensure that URLs serving icons are from the same domain as the client/server or from a trusted domain. Consumers SHOULD also take appropriate precautions when consuming SVGs, because an SVG can contain executable JavaScript.